**The Compliance API shows some old sessions under our project, from back when it was still a classic project. Being listed there means they get deleted with it, right?**

That inference doesn't hold. After a classic claude.ai project is upgraded to the new projects experience, the Compliance API lists sessions from before the upgrade under the new project, and it does so until the delete. Appearing in that list is no guarantee of removal: pre-upgrade sessions can remain after the Delete project endpoint runs.

The reverse gap exists too. The session list can leave out some older sessions that the delete still removes, so export what you must keep first. These endpoints are available only to Claude Enterprise organizations.